An agency reuses one starter project for every appointment-reminder bot it ships. The project asks Claude for instant replies with no reasoning, and it also carries a few beta headers left over from old experiments. It runs for most clients, yet every call returns a 400 error for one client whose organization is HIPAA-enabled.

The instant-reply setting is not ruled out there. Turning off thinking on the Messages API (`/v1/messages` with `thinking`) is HIPAA eligible. The header to look for is `thinking-display-titles-2026-12-01`, the beta header for thinking titles. Thinking titles aren't HIPAA eligible, so any request from a HIPAA-enabled organization that includes this header is rejected with a 400.

The agency should drop that header from this client's build and keep its `thinking.type` value, provided the model accepts it. Claude Haiku 5.5, for instance, takes `"disabled"` at `high` effort or lower.